"This corporate identity belongs to an Enterprise that manages access through their own Claude account. Sign in to your organization's Claude account to use this connection." A person sees this when connecting a service to Claude fails at sign-in because the email address is on an Enterprise's verified domain and the Claude account is outside that Enterprise. Admins aren't told about the failure; it is visible to the person alone. The cause is that the organization enabled "Restrict verified-domain connectors to your enterprise" on its Claude Enterprise plan.